Marta builds a report generator for a small accounting firm. Her project has a dozen instruction packages on disk, but this agent should draw on just two. Her workaround has been moving folders out of the way before each run.

The Claude Agent SDK handles this with the `skills` option on `query()`. A skill is a directory holding a `SKILL.md` file, and passing a list of names lets Claude invoke only those skills. Her own skills go in the list by directory name, so `.claude/skills/pdf/SKILL.md` is listed as `pdf`:

```python
options = ClaudeAgentOptions(skills=["pdf", "docx"])
```

```typescript
const options = { skills: ["pdf", "docx"] };
```

A skill that comes from a plugin is written in the form `plugin:skill`. The folders can stay where they are.